Access Transparency, which records Anthropic personnel access to covered data, turns on one workspace at a time. On Claude Platform on AWS it has two triggers: turning on Enterprise Frontier Safeguards (EFS, in beta) for the workspace, or attaching a customer-managed key to it. On Claude Platform or Claude Models on Google Cloud (Anthropic managed), those two triggers apply along with a third, which is turning off Anthropic Human Review for that workspace.